**For Managed Agents workflows, leaving `predefined_agents` as null is the same as passing an empty list, right?**

Right. In the Claude Managed Agents workflows configuration, null and an empty list both mean no predefined agents, and null is the default. The optional `predefined_agents` array lists the saved agents that a workflow run's plan can use, where the plan is the program that the agent writes for the run. It holds at most 20 entries. An explicit empty list looks like this:

```json
{"type": "enabled", "predefined_agents": []}
```

One rule limits this choice: if `inline_agents` is disabled in the workflows configuration, `predefined_agents` must name at least one agent.